The fsi-strip-profile skill, part of the investment-banking plugin in Anthropic's anthropics/financial-services GitHub repository, requires a 4:3 aspect ratio for strip profile (company profile) slides. It marks this setup step as critical and describes 4:3 as the standard investment banking pitch book format. Slides are built with PptxGenJS, where the layout is set as follows and yields a slide 10 inches wide by 7.5 inches tall:

```javascript
const pptx = new pptxgen();
pptx.layout = 'LAYOUT_4x3';  // 10" wide × 7.5" tall - MUST USE THIS
```